Whenever a patron switches genre, a public library's reading recommender fetches a fresh batch of catalog entries and swaps them into the system prompt. The developer expected the untouched chat history to stay reusable, but the logs show it being written again after each swap.

The position of the entries explains it. The app uses prompt caching in the Claude Messages API with four `cache_control` breakpoints (markers that each end a cached segment) in the order tools, instructions, RAG documents, conversation. Replacing the RAG documents, here the retrieved catalog entries, leaves only the first two segments reusable: tools and instructions. The conversation sits after the documents, so it is invalidated along with them even though its text is identical.

On models with preserved thinking, this swap can also return a 400 error when the request sends thinking blocks back. There, new entries belong in a new message.